**Direct query mode in the policy-monitor skill**

The AI Governance plugin (`ai-governance-legal`, in the anthropics/claude-for-legal repository) includes a skill called policy-monitor. In its direct query mode, a user describes a proposed AI practice and Claude compares it with two references: the organization's current AI policy and its use case registry, the list of AI use cases and their status.

The comparison is a table with six rows:

1. Use case category
2. Scope of AI use
3. Automated decisions
4. Disclosure to affected parties
5. Vendor data use
6. Human oversight

Each row sets the current policy or registry position beside the proposed practice, and a verdict column carries one of three values: 🟢 Covered, 🟡 Gap or 🔴 Conflict. For the first row, Claude looks the category up in the registry, where its status can be approved, conditional, never, or not present.

Results are written up as an "AI Policy Check". Its first item is a bottom line reading POLICY UPDATE REQUIRED, ADVISABLE or NO UPDATE NEEDED. Sections follow on what's covered, what's missing, what conflicts, the use case registry and timing. An entry under what's missing has three parts: a quotation of the current policy (or the word "Silent"), the legal, reputational or expectation reason that the gap matters, and suggested language for a named section of the policy.

Conflicts have their own rule. Claude is told to state which side has to change. In the usual case the practice adjusts to match the policy; the alternative is that the policy is updated to a defensible new position. The skill's instruction on leaving both in place is "never silently accept both".